A cost accountant whose plant runs Infor M3 opens the new plant profile expecting to find standard cost. It appears instead among the missing items, and he asks whether setup went wrong.

Nothing failed. Standard cost is not available from M3 to the Claude for Manufacturing plugin, so the M3 version of the Cost fields line in the profile's ERP scope records it that way and places it on the gaps list, the list of things still missing. Last purchase price is taken from purchase order lines. The sample in the `onboarding` skill's `erp-scope.md` reads:

```markdown
- **Cost fields:** standard cost - not available from M3 (on the gaps list) -
  last purchase price from purchase order lines
```

For M3, the recorded read order is last purchase price from purchase order lines first, then a supplied cost.